**Events that trigger a download of claude.ai plugins outside the terminal**

Starting a session yourself is one trigger for downloading the plugins enabled on your claude.ai account, and Claude opening a thread in your project is another; both apply to Claude Code cloud sessions. A separate case places the plugins in the session's own environment at session start, which is how Cowork handles them. In either setting the downloaded plugins are synced plugins, identified as `<name>@synced`.